**invoice-chase and its gotchas.md file**

The invoice-chase skill belongs to Anthropic's small-business plugin, which is published in the GitHub repository anthropics/knowledge-work-plugins. Among the skill's reference files is `small-business/skills/invoice-chase/reference/gotchas.md`, which describes itself as "Known failure modes for invoice-chase." The file covers problems that arise when chasing overdue invoices across four systems: QuickBooks, PayPal, Stripe and Airwallex. Its entries describe how a run can go wrong and what Claude should do in response.